A freelance developer running Anthropic's example container for Claude Code finds that a download from a client's package server never goes through from inside the container, though it works on her laptop. She wants to know what in the setup controls outgoing connections.

The file to look at is `init-firewall.sh`. In the Claude Code reference dev container, from the `anthropics/claude-code` repository, this script limits outbound network traffic to the destinations the script allows. She should check whether the client's server is among them.

A firewall inside a container requires extra permissions, so the reference adds the `NET_ADMIN` and `NET_RAW` capabilities through `runArgs` in `devcontainer.json`. Claude Code itself needs neither the script nor those capabilities, and she can leave them out and rely on her own network controls. If she runs with `--dangerously-skip-permissions`, she should keep egress restrictions in place.